Claude Fable 5.2's thinking blocks, the reasoning it produced on earlier turns, are removed by the API when a conversation continues on Claude Opus 5.5, which can't read them. The removal happens before the model receives the request, and the removed blocks aren't billed. The request succeeds, and the conversation's text and tool calls stay intact. Turns after the switch proceed without Claude Fable 5.2's reasoning, and the first of those turns has higher cost and latency.